Microsoft Foundry (hosted on Azure) omits seven models that Microsoft Foundry (hosted on Anthropic) lists for mid-conversation system messages, the `role` `"system"` entries a developer appends to `messages` in the Messages API. The omitted models are Claude Fable 5.2, Claude Fable 5.1, Claude Fable 5, Claude Mythos 5.2, Claude Mythos 5.1, Claude Mythos 5 and Claude Opus 5.6. The remaining six models on the Anthropic-hosted list appear under both hosting options.